Prefill, meaning an assistant turn placed at the end of `messages` (`Messages` in C# and Go), isn't allowed in a Messages API request to Claude Opus 5.6. The sampling parameters `temperature`, `top_p` and `top_k` must be omitted as well. Either mistake can return a 400 error, regardless of the model the code came from. This Python request satisfies both rules, ending on a user turn with no sampling settings:

```python
client.messages.create(
    model="claude-opus-5-6",
    max_tokens=4096,
    messages=[{"role": "user", "content": "..."}],
)
```